**Does the Anthropic C# SDK append per-request handlers like the other SDKs?**

*I came over from the Python SDK, where middleware added for one call goes behind the client's middleware. I expect C# to do the same thing.*

C# works differently. In the Anthropic C# SDK, middleware (code that runs before a request is sent and after the response arrives) is registered as a list of handlers, for example `Handlers = [first, second]` when creating the client. To add middleware for a single request, you set an entirely new handler list for that request.

That list determines the order. The handler listed first wraps the ones that follow, so its "before" code runs first and its "after" code runs last. If you want your logging handler to wrap a one-off timing handler, put both in the list with logging first. Every other Anthropic SDK places the addition after the client's middleware.